Claude for M365, the Claude-powered add-ins that work inside Excel, PowerPoint, Word, and Outlook, gives enterprise admins three observability capabilities: OpenTelemetry audit, usage analytics, and spend tracking. These belong to the area of security, admin auditability, and analytics, which also includes security architecture diagrams. They are part of the enterprise admin side of a deployment.